**Doesn't everyone need to link a claude.ai account before using `@Claude` in Slack? A colleague who never linked one just gave it a task in our channel.**

That rule belonged to the earlier Claude in Slack. After the switch to Claude Tag, someone who has never linked a claude.ai account can hand Claude work in channels by default. Claude Tag acts in channels under one agent identity with org-level service credentials, not as the person asking.

An admin decides whether this stays open. The access restriction setting can narrow it to members of your organization. One-to-one direct messages work differently: they still run on the user's own claude.ai account.